**Q: A developer added an MCP server in yesterday's upload, but the plugin still lists `reach: contained`. Is the API wrong?**

Probably the new build isn't being served yet. On a plugin object in the Claude Enterprise Plugins API, `reach` and `content_scan` describe only the served version, the one members receive. Whenever `latest_version_id` differs from `served_version_id`, a newer unserved version exists; list the versions to check it:

```
GET /v1/organizations/plugins/{plugin_id}/versions
```

Keep a second limit in mind. `reach` is a stored value, normally worked out when a version is stored and under the rules of that time, so for an older version it can understate how far the version actually reaches.